Ten minutes before a client arrived, an account manager at a logistics firm realized she had no room reserved and no idea what the client had spent lately. Small chores of this kind are where Travis Bryant, Head of US Mid-Market GTM at Anthropic, says he gains the most from Claude Cowork. Most of the time he saves falls into about 90 minutes of small daily wins, which he also calls micro-optimizations. Two skills, meaning jobs he has set up for Claude Cowork to run, illustrate this. Each morning a scheduled task runs a skill that scans his Google Calendar and books a conference room for any external meeting that is missing one. A second skill runs customer call prep before each meeting. It pulls spend from BigQuery and pipeline status from Salesforce into a brief that is waiting when he opens his laptop.